**Bookkeeping for jobs that finish later**

A theater's lighting assistant, written in Python, previews several scenes in the background. When a preview crashes, the code can't say which scene it was or which of Claude's requests it answers. With async tools on the Messages API, where a slow call is first answered with `"status": "running"` and completed later, the API doesn't report which calls are running. The application tracks them.

Anthropic's Python example loop does so with three dicts, all keyed by `tool_use` id:

```python
last_results: dict[str, ToolResultBlockParam] = {}
running: dict[str, futures.Future[str]] = {}
packages: dict[str, str] = {}
```

`running` holds the futures of calls whose final result isn't in `messages` yet. `packages` holds whatever identifies each running call's work, for the result if the call fails or gets stopped; the theater would store scene names there. `last_results` holds the results in the last message for as long as no response from Claude follows it.